**Short-answer review: repositories in self-hosted Claude Managed Agents**

Answer each question before reading the model answer beneath it.

**1. One user wants an agent to explain how a codebase handles retries. Another wants an agent to process a set of CSV files from a shared folder. Which request calls for a Git repository?**

The first. A repository suits code review, questions about code, and changes that should land on a branch for a team to review. The CSV files aren't in a repository, so the second user should move data in and out of the session.

**2. A teammate pushes three commits after the session has started. The agent reports on the older code. Is something broken?**

No. A self-hosted server doesn't refresh a session's clone, so the sandbox still holds the earlier state. The remedy is an instruction telling the agent to fetch newer commits.

**3. The access token for an attached repository has to be replaced. Which request does the client send?**

The token rotation request from the Claude Managed Agents "Accessing GitHub" guide. The requests in that guide, for attaching repositories as well as rotating tokens, work on a self-hosted server.

**4. An administrator applies the setting below and declares that repository skills can no longer influence agents. Evaluate the claim.**

```yaml
git:
  repository_skills: false
```

The claim is wrong. Repository skills live in the `.claude/skills` directory, and agents can always read them. The setting merely keeps the server from pointing agents to them. Whoever can commit to the repository can still instruct the agent through that directory, so the check that matters is who has commit rights, made before the repository is attached.